**Finishing a ticket queue without hitting context limits**

Fetch, classify, research, prioritize, route, draft and complete were the 7 steps applied to each ticket by a customer service agent in a Claude Cookbook demo published November 24, 2025. The agent got through all 5 tickets and never ran into a context limit, because its conversation history was compressed into a summary along the way. The compression came from SDK-based automatic context compaction, controlled by the `compaction_control` parameter of the Anthropic Python SDK. It is useful on older models or with a cheaper summarization model, while server-side compaction was recommended on Opus 4.6.